The maker of a flashcard app wants responses with no reasoning step and hasn't settled on an effort level, the setting at `output_config.effort` for how much work goes into a response. Tests on Claude Opus 5 failed at `xhigh`, and the question is whether Claude Sonnet 5 will fail the same way.

Claude Sonnet 5 turns thinking off when the Messages API request sends `"disabled"`, and it lacks the effort limit that Claude Opus 5 and Claude Haiku 5.5 have. Those two models return a 400 error for `"disabled"` at `xhigh` or `max`.

```json
{
  "thinking": {"type": "disabled"}
}
```

The field must be sent explicitly. With no `thinking` field, Sonnet 5 uses adaptive thinking, where Claude determines whether and how much to think. A fixed token budget isn't available either: type `"enabled"` returns a 400 error on Sonnet 5.